Message threads offers a benefit that scales with conversation size, according to Anthropic. The company's wording is: "The more context an agent carries, the more message threads can reduce time to first token." Time to first token is the wait before Claude starts responding. Message threads is the Messages API feature that lets an agent send only what is new since the last turn.